**Reading a workload authorization grant, field by field**

Agents in a self-hosted Claude Managed Agents deployment reach an MCP server with access tokens. To get one, the deployment signs a JSON Web Token (JWT) called a workload authorization grant and trades it at an OAuth authorization server. The trade uses the JWT bearer grant type from RFC 7523, with two parameters beside the JWT: `resource` and `scope`. The authorization server examines all of the following on every request.

**The header.** `typ` must be `oauth-wag+jwt`, which follows the Workload Authorization Grant draft specification.

**The signature.** Four algorithms qualify: `RS256`, `ES256`, `ES384`, and `ES512`. The signature has to verify under the key set trusted for the grant's `iss`. The administrator gets that key set, the one at the deployment's `jwks_uri`, from the deployment's operator along with the deployment's issuer URL.

**Recipient and freshness.** `aud` holds the authorization server's own issuer URL, the time in `exp` is still ahead, and the `jti` value is new.

**The agent.** Identity comes from two claims read together, `iss` and `agent_id`. The pair must name an agent that the operator listed for this authorization server. `sub` is no substitute, because it can change, and neither is a claim that several agents have in common.

**The parameters.** Once the agent is known, two permission questions remain. Can it use the MCP server named in `resource`? Can it have what `scope` asks for? A request without `scope` is judged against the authorization server's default.

An authorization server that is unable to perform one of these checks shouldn't accept grants. Keycloak is the single exception: it lacks the `typ`, `agent_id`, and `resource` checks, and a dedicated setup guide makes up for them.